**Pull request: stop rebuilding the prompt on every turn**

*Why.* Our travel-planning assistant calls the Claude API through our own request builder. In the Claude Fable 5.2 trial, follow-up turns returned a 400 error reading `The block is bound to a different conversation`. That message means the request failed the prefix check, in which the API tests whether anything placed before a thinking block (the model's recorded reasoning) differs from what was there when the model produced it. Claude Mythos 5.2 behaves the same way. The 400 response is a breaking change from Claude Fable 5.1.

*Cause.* The check spans the `system` prompt, the `tools` and all earlier messages. Our builder disturbed each one:

1. It wrote the current time into `system` on every call.
2. It removed the hotel search tool from `tools` once a hotel was booked.
3. It deleted old messages and regrouped the blocks in stored assistant turns.

*Changes.*

- `system` and `tools` are fixed when a conversation starts and stay identical until it ends.
- `messages` only grows. Earlier entries are never altered, moved or deleted.
- Assistant turns are stored and resent exactly as the API returned them, with all blocks in their original order.

*Out of scope.* Our internal research agent runs on the Claude Agent SDK. The prefix check requires no work when the Claude Agent SDK, Claude Code, claude.ai or Claude Managed Agents builds the requests.

*Testing.* Self-built requests that change the system prompt, tools or history need testing before a switch from Claude Fable 5.1 or Claude Mythos 5.1. This branch replays multi-turn trips against Claude Fable 5.2 before the production model changes.